**Stopping an agent from starting runs or delegating**

To take both abilities away from an agent in Claude Managed Agents (beta), state the off value explicitly for each, as below; they then stay off until an update re-enables them. Clearing a setting with `null` has the reverse effect, because both default to enabled under `multiagent_20261001` (a type Amazon Bedrock doesn't have). The value to send for `workflows` and for `subagents` is `{"type": "disabled"}`.

```json
{
  "multiagent": {
    "type": "multiagent_20261001",
    "workflows": { "type": "disabled" },
    "subagents": { "type": "disabled" }
  }
}
```